At a logistics firm, Farida wants her Claude assistant on Amazon Bedrock to look up shipment status through functions she has already written. For now she copies results into the chat by hand.

The topic she needs is tool use, and the Claude Academy course "Claude with Amazon Bedrock" has a "Tool use" module on it. After Introducing tool use, the lessons cover tool functions, JSON Schema for tools, handling tool use responses, running tool functions and sending tool results. They continue with multi-turn conversations with tools, adding multiple tools, batch tool use, structured data with tools, flexible tool extraction and the text editor tool.

Farida can work from Tool functions through Sending tool results for her first lookup, then take Adding multiple tools when she connects further functions. The quiz on tool use follows the text editor lesson.